**I ranked my Claude API savings ideas by dollars, and switching to a cheaper model is on top. Do I start there?**

No. The ranking tells you which ideas make the cut and where to spend your evaluation budget, but it doesn't set the sequence. Apply the shortlisted changes in a fixed order. Free wins come first: changes such as prompt caching, input and output token cleanup and batch processing, which lower the bill without lowering quality. Effort and budget settings come second, and model choice comes last, because those tradeoffs exchange cost for intelligence. One exception applies: in a hillclimb loop against an eval, you can explore model and effort combinations early, since the eval can reveal a stronger model at lower effort being cheaper.